Claude Code cloud scheduled tasks (formerly called routines) and Cowork scheduled tasks share three limits in the Compliance API. First, none of its endpoints lists the tasks that an organization has. Second, the Activity Feed, which logs organization events, gets no record when a user creates, edits, or deletes a task. Third, removing a task removes the sessions that its runs started as well.